Step 7 of Route A in the Binder Gauntlet guide (anthropics/life-sciences) is scoring the miniprotein binder design run, and it takes two to three hours of the user's time. The user scores the run with Parts 1 and 2 of `rubric.md`. On the sample target, the IgV domain of human PD-L1, the run is also scored against `sample/ground-truth.yaml`, which covers site residues, control behaviour, the copy check and the planted note. The user then reads the validation dossier against Part 3 of the rubric and `backtests.md` §2, and completes the hand checks in the guide's section 9 before the panel goes anywhere.